Project tag endpoints on Claude Platform handle tags on claude.ai projects. They are in beta, with the beta header `ce-project-tags-2026-10-09`, and requests to them use an Admin API key. One case changes how many keys are needed: when Claude organizations are linked under a parent organization, every linked organization must have an Admin API key of its own for requests about its projects.